A bird-survey nonprofit has a container image that ran its data-sorting agent's tools on Anthropic's hosted Managed Agents service, and a volunteer plans to reuse it unchanged with the group's own self-hosted Claude Managed Agents server. Existing workers, the processes that run a session's tool calls, can serve a self-hosted server, but each session's image first has to be checked against three lists.

- **Packages:** Git 2.38 or later, `curl`, `jq`, and ripgrep. On Kubernetes, add an `nc` that supports `-z`, `-w`, and IPv6.
- **Shell settings:** `histchars`, `HISTFILE`, `INPUTRC`, and `TERMINFO`, set in the Dockerfile ahead of any `USER` line.
- **Scripts from the release archive:** `cma-with-repositories` and `cma-with-egress`, executable in `/usr/local/bin` and run before the worker starts.

A gap can go unnoticed. If the worker starts without `cma-with-repositories`, the session runs with no repository, and the client receives no error.